At Nadia's agency, the endpoint team sends out new versions of every desktop application through its own management system on a monthly schedule. She wants Claude Desktop to follow that routine and not update itself in between.

Claude for Government leaves this decision to the agency as part of a fleet deployment. An agency that distributes Claude Desktop updates itself takes three steps:

1. Block automatic updates on the Config page of the web portal.
2. Lock the setting. A tenant administrator locks a value for everyone from Config in the tenant view by choosing Must use this value and saving.
3. Add the profile key given in the Claude for Government documentation.

After a profile change, the app must be fully quit and reopened. An agency that does not distribute app updates itself leaves automatic updates on.